**Back when I ran plain cloud jobs, I treated pulling permissions as the emergency brake. Same deal for Claude agents on Google Cloud?**

No, that habit doesn't carry over. For Claude Managed Agents (beta) on Claude Models on Google Cloud (Anthropic managed), revoking Google Cloud access stops neither a session that is already running nor a scheduled deployment.

The brakes are inside Managed Agents. Send a `user.interrupt` event to the session: the model response stops immediately, although a tool call in progress can complete first. For a scheduled deployment, pause it to block new scheduled runs (manual runs remain allowed), or archive it to end the schedule permanently. Sessions already running continue after either action, so a scheduled agent needs the interrupt as well.